**What signs in a codebase tell me to alias `httpx` globally instead of fixing imports for `anthropic` Python SDK 1.x?**

Check first that the code is an application, then look for either of two things:

- Clients, transports or exception types are shared between the SDK and your other `httpx` code.
- You rely on tooling that patches `httpx` itself, such as tracing, APM instrumentation or HTTP mocking.

Either one favours `httpx2.alias_httpx()`, which makes `import httpx` and `import httpcore` resolve to `httpx2` and `httpcore2` across the process. `httpx2` is the fork that SDK 1.x uses for HTTP. The call must precede any import of `httpx` or `httpcore`.

Libraries follow a different rule. Never place the call on a library's import path on behalf of its users; switch that library's imports to `httpx2` instead.